**Still `bun run setup` to create the agent in the Linear Managed Agents quickstart?**

No, `bun run setup` is gone. That command belonged to the old version of the Linear × Claude Managed Agents example in claude-cookbooks. In the version in anthropics/claude-quickstarts, the agent and its environment (the sandbox that a Managed Agent runs in) are defined in YAML files that match `agents/linear-assistant/*.yaml`. You create them with a setup script and the `ant` CLI. The script is:

```
./agents/setup.sh
```

If you have notes or automation from the old version that call `bun run setup`, switch them to `./agents/setup.sh` and the `ant` CLI.